Which infrastructure changes go ahead without a question, and which wait for the user? Under one Claude Code plugin's default, low-risk plans are applied by Claude on its own, while every other plan and every destroy needs the user to be asked first. A user can alter that arrangement through AGENTS.md or CLAUDE.md. The plugin is Turf, and this description comes from its listing in the Claude marketplace.